**Giving the owner something to verify or dispute**

"Coverage seems fine" leaves the owner of a Claude-powered app with nothing to confirm. "22 of 50 inputs are billing questions and 3 concern cancellations" lets the owner compare the mix with real traffic and object if it is off. Pointing at a specific case by its name, or citing a measured score, works the same way. In the `/claude-api build-eval` workflow, remarks offered about a proposed input set are expected to take this form: quantitative observations.